**Saying what "done" looks like**

Marcus runs a small recipe website and has drafted a request for Claude that reads "improve the search endpoint." He plans to start the job from his phone and look at the result after dinner.

He can do that with a Claude Code cloud session, which starts from Claude Mobile among other places and works on a GitHub repository without active supervision. The draft needs rewriting, though. A cloud session prompt works better when it specifies success criteria rather than vague goals like "improve" or "fix." Marcus could send this instead:

```
Add rate limiting to the /api/search endpoint.

The rate limiter should:
- Allow 100 requests per minute per API key
- Return 429 status when limit exceeded
- Reset limits after 60 seconds
- Track different API keys independently
```

Each line names an outcome that Marcus can check in the pull request Claude creates.